The Edit button on waiting chat messages was reverted in Claude Desktop v19.9903.0, released on 2026-12-10. The button in question was the one on messages that wait for Claude's reply in a chat. The revert was one of the general changes in that release, which bundled Claude Code 2.1.341.